The sample OOM (out-of-memory) runbook in Anthropic's claude-cookbooks repository, `managed_agents/example_data/sre/runbooks/oom.md`, uses its second triage step to send the responder to the affected service's Kubernetes deployment manifest. The manifest path follows this pattern, with `<service>` standing for the service name:

```
infra/k8s/<service>-deploy.yaml
```

Inside that file, the responder checks the container memory limit at this field:

```
spec.template.spec.containers[].resources.limits.memory
```

This step comes after confirming that the kubelet OOM killer (exit 137) caused the kill.